`run_tools`, with a plural name, is a Python function in the notebook for Claude Academy's "Claude with Amazon Bedrock" course. It collects the `toolUse` parts. It is defined after the similarly named `run_tool`, in the same notebook cell. The two functions have different jobs: `run_tool(tool_name, tool_input)` is the routing function that matches one tool name and calls the corresponding function, while `run_tools` does the collecting.